**Specification: `place_result` for async tool results after a discarded response**

*Context.* An application on the Claude API sometimes discards a response, for instance an empty one or one that `max_tokens` truncated during a tool call. The most recent `user` message then remains the end of `messages`, so a new result for an async tool call must go inside it. One message holds at most one result per call.

*Terms.* A first running result is the call's initial block saying that work is under way. A progress update is a later result with `"status": "running"` that carries output.

*Logic (Python, with application-defined helpers):*

```python
old = find_block(last_user_message, new["tool_use_id"])
if old is None:
    add(new)
elif is_progress_update(old):
    replace(old, merge_output(old, new))
elif is_final(new):
    replace(old, new)
else:
    hold(new)
```

*Requirements.*

1. With no block for the call, `add` applies to running and final results alike.
2. `merge_output` keeps the output of both results and takes the new result's `status`. Dropping the old output loses it. Phrases like "so far" may remain, because the API tells Claude a late result's `status`.
3. A final result that replaces a first running result stands alone and still names the work, for example by job ID.
4. `hold` leaves the first running result unchanged, since output has no place there, and saves the new output for the final result. A caller that needs it sooner resends the request and sends the output as a late result once Claude has responded.
5. No branch touches other blocks. The answer to a call of the `wait` tool stays even next to a new result, because it records how that wait ended.